# Troubleshooting: a `claude plugin` command can't find your plugin

Three Claude Code shell subcommands, `details`, `configure`, and `restore-set-aside`, each print a distinct message when the plugin argument matches nothing. The wording points to the fix.

## ``Plugin "formatter" not found. Run `claude plugin list` to see installed plugins, or pass --plugin-dir <path> to load one from disk.``

This comes from `claude plugin details`, which exits `1`. The command only inspects loaded plugins. Install the plugin, place it in a skills directory, or add `--plugin-dir` or `--plugin-url` to the same command.

## ``Plugin "<name>@builtin" not found. To see the built-in plugins, run `claude plugin list`, or /plugin in a session.``

`claude plugin details` prints this variant when the ID ends in `@builtin`, the suffix for plugins built into Claude Code, and no such plugin turns up. Check the name against either listing that the message suggests.

## `No installed plugin has the id "<plugin>".`

`claude plugin configure` (v2.1.285 or later) prints this and exits `1` when no loaded plugin has the id you gave. A bare `name` isn't accepted. Copy the full `name@marketplace` id from `claude plugin list`:

```bash
claude plugin list
claude plugin configure formatter@my-marketplace
```

## `No options or secrets are set aside for <plugin>.`

This message belongs to `claude plugin restore-set-aside` (v2.1.321 or later), the command for options and secrets that were set aside after an organization replaced a marketplace with a same-named one. Verify the argument first, since a bare `name` matches nothing. The correct `name@marketplace` id is in a note that `claude plugin list` prints when you run it without `--json`.